**Already submitted by another organization** is a message that the developer portal for Anthropic's directory (claude.ai/directory/manage) can show when it refuses **Submit for review**. One cause is an earlier plugin submission, made through the Claude Console form, for the same repository and folder. The refusal can occur until that Console submission is either withdrawn or moved to the portal.